The morning-note skill in Anthropic's anthropics/financial-services repository is organized as a workflow of four numbered steps. Step 1 is Overnight Developments, a scan of events across the coverage universe. Step 2 is Morning Note Format, the template for the note. Step 3 is Quick Takes on Earnings, used when a covered company has reported. Step 4 is Output, which sets the delivery format and the length limit.